**Fallback requests under ZDR or customer-managed keys**

Claude API requests made with customer-managed encryption keys or under zero data retention (ZDR) aren't sent straight to a fallback model that answered earlier in the conversation. The shortcut depends on a stored record, and none is written for them. For other eligible requests, that record holds two items, the model's ID and a hash of how the conversation begins, without the content. The shortcut these requests lack is sticky routing, part of the server-side fallback beta.